**Channel removal in Claude Tag is permanent**

Channel removal is an irreversible operation in Claude Tag, the product in which someone mentions Claude in a Slack channel and Claude answers in the thread. Removing a channel deletes two things: the channel's sessions and the channel's memory. There is no undo. Claude Enterprise organizations that automate channel management with the beta Claude Tag API need to plan for that loss before a script removes any channel.